`otlpResourceAttributes` ("Resource attributes") has been a managed-configuration key in Claude Desktop on 3P (third-party deployments) since version 1.5354.0. It holds a name → value object of extra attributes that are attached to every span, metric and log sent to your OpenTelemetry collector. Two attribute names behave in a particular way. An `enduser.id` set here takes priority over the signed-in user's identity, while a `service.name` set here applies to Code sessions only.